**Why replay answers are so short, and why they are still billed**

Responses collected during a preserved-thinking measurement can be tiny without harming the result. On models with the check, including Claude Sonnet 5.5 and Claude Mythos 5.1, the Claude API decides whether replayed thinking blocks are valid before generating any output. Input has to be sent in full, so a replay against `/v1/messages` spends real money: requests × input size, priced at freshly fetched rates. The short responses come from the Python probe `drop_block_probe.py`, whose default cap on `max_tokens` is 16.